Automated software testing and background information gathering have something in common: speed isn't critical to either. That makes them good candidates for letting Claude drive a desktop, provided the work runs in a trusted environment. Interactive scenarios are a weaker match, since the response time might fall short of regular human-directed actions. This latency limitation belongs to the computer use tool on Claude Platform.